# How to Set Up Claude Cowork for a Pattern Consistency Audit

A pattern consistency audit has Claude find the existing surfaces in a product that already use a given design pattern. These steps prepare Claude Cowork to run one.

**1. Add the Design plugin if you can.** Its design-system skills come structured to inventory components and cross-reference their locations, so they give the audit a head start. If your admin manages plugins and the Design plugin isn't available yet, skip this step, because the audit prompt runs without it.

**2. Connect your tools.** A connector lets Claude work directly with one of your systems. Add one for each tool you want Claude to use. You control permissions and access.

- **Figma:** Claude searches your component libraries and shipped files for every instance of the pattern.
- **GitHub:** Claude finds where the pattern is implemented in the product and who owns that surface.
- **Amplitude (optional):** Claude pulls engagement and conversion for each surface, which grounds the reuse recommendation in data.

**3. Set a working folder.** Drag the files you'll use into a single folder. Good candidates are a Figma export of the design system, screenshots of surfaces you already know about, and the product sitemap. Point Claude at the folder in Cowork's chat bar. Claude reads from it and writes the finished audit back to it. An audit of inline filters might use this folder:

```
Design-system / Audits / inline-filter
  component-inventory.md
  search-results-current.png
  surface-ownership.csv
```

**4. Create a project from your design-system folder.** The project keeps the component inventory and the ownership map attached for every audit you run.